The Claude Enterprise Analytics API had three undercount fixes described on November 23, 2026, and each had its own UTC start date. The web search fix applied to data from November 17, 2026, the connector user fix from November 19, 2026, and the project activity fix from November 20, 2026. The first two were already live, while the project fix was scheduled to go live on November 24, 2026. Counts already pulled for those days or later could change, and none of the fixes recounted earlier days.